Effort is the Claude API setting to lower when thinking makes up most of a response's output and drives the latency. Where turns in a conversation differ, it can be set per message. Turning thinking off entirely is the steepest version of the same trade. Both moves give up capability directly in exchange for speed, so check their effect on the typical wait and on the slow tail, meaning the slowest tasks.